**Streaming thinking summaries on Claude Opus 5.6 and Claude Sonnet 5.6**

Thinking summaries, the readable accounts of Claude's reasoning in Claude API thinking blocks, arrive late in a stream from Claude Opus 5.6 and Claude Sonnet 5.6. Each summary is sent after the reasoning ends, and no request setting makes it come sooner, so keep the stream open. Two beta features cover the wait. A streamed estimated token count shows progress while Claude thinks. Thinking titles, requested in place of summaries, show what Claude is working on.